A transport planner, Oskar, inherited a set of online charts from the person who held his job before him. He wants to know what is there, what numbers sit behind each chart and how each one is set up, and he wonders whether Claude has tools for looking these things up.

The Flourish Connector, a Claude plugin for working on real Flourish projects, lists five tools whose names begin with list or get:

```
flourish_list_templates
flourish_list_visualisations
flourish_get_template_details
flourish_get_visualisation_data
flourish_get_visualisation_settings
```

Two of the names concern templates, which the connector chooses from when it builds a chart: `flourish_list_templates` and `flourish_get_template_details`. The other three concern visualisations. Going by the names, Oskar's three questions line up with `flourish_list_visualisations`, `flourish_get_visualisation_data` and `flourish_get_visualisation_settings`. These five are half of the connector's ten tools.